# Decision guide: where to use Claude for a given task

Anthropic's article "What's new in Claude: Turning Claude into your thinking partner," dated November 20, 2025, covered the Claude apps. It said that the features shipped over the past few months, including memory, voice and file creation, together make Claude a thinking partner. It also held that such a partner is not useful if it is stuck in one place. The questions below match tasks to the three settings that Anthropic described.

**Is the task a message, a calendar invite or a plan that depends on where you are?**
Use Claude on mobile. There it can draft messages, create calendar invites, or make plans using your location.

**Does the work happen in a browser?**
Use Claude in Chrome, which brings Claude into the browser. Anthropic named three jobs for it:
- handling forms
- extracting data
- automating repetitive steps

**Is the needed information, or the action to be taken, inside another tool?**
Use Claude's connections to outside tools. Anthropic listed Notion, Canva, Slack, Linear and Figma, followed by "and more," so those five are examples rather than the full set. Once connected, Claude can pull in context from a tool and take action directly.

Anthropic grouped these three settings under the heading "Work wherever you are," and summarized them by saying that Claude now meets users where they are working.